Claude's unified directory is a single place to browse skills, connectors, and plugins, which are the things that customize Claude. A user can find and install any of the three from the directory without switching between separate menus. For organizations on Team and Enterprise plans, the directory has a second role: skills and plugins that have been published to the organization appear there too.